**Q: A colleague told me "free software" in GPLv3 doesn't mean zero cost and that people may charge for copies. That sounds odd, but is she right?**

She is. The preamble of the GNU General Public License version 3, reproduced for FFmpeg 7.0.2 in the third-party notices of the anthropics/skills repository, says: "When we speak of free software, we are referring to freedom, not price." It explains that the General Public Licenses are designed to make sure you can distribute copies of free software and charge for them if you wish, that you receive source code or can get it if you want it, that you can change the software or use pieces of it in new free programs, and that you know you can do these things.